**When a `tools/call` response comes in, how can I tell whether it's the real result or a task handle?**

Read the `resultType` field on the result object. A request eligible for tasks may return its standard result or a `CreateTaskResult`, the handle you poll, and `resultType` is the discriminator. SEP-2322 introduced the field, and the MCP Tasks extension in SEP-2663 (created 2026-04-27) adds the value `"task"`:

```typescript
type ResultType = "complete" | "input_required" | "task" | string;
```

Servers MUST set `resultType` to `"task"` whenever they return a `CreateTaskResult`, and MUST NOT put `"task"` on any other result type. SEP-2663 is a historical record of the accepted design, so verify against the current MCP specification.